Entries in `mcp.private_hostnames` work alongside `mcp.allowed_hostnames` in self-hosted Claude Managed Agents: a private Model Context Protocol (MCP) hostname belongs in both lists, and the private list takes it without a port.

```yaml
mcp:
  allowed_hostnames:
    - mcp.internal.example.com
  private_hostnames:
    - mcp.internal.example.com
```

Apply the change afterward. Limit this to names whose DNS records are yours to control, because the controller of those records can point your server at other private addresses in your network.